**Q: I'm new to Claude Desktop and can't find where to add a remote machine over SSH. Where's the button?**

Start in the **Code** tab of Claude Desktop and open the environment selector. You can recognize this control by its tooltip, which reads **Runs on** or **Environment**. In it, select **Add SSH connection**. If that item isn't listed, open the **Other machines** submenu first.

Sometimes the environment selector itself is hidden. In that case, open the folder menu, which is the first control under the prompt box, and then open its **Environments** submenu. Selecting **Add SSH connection** opens the dialog where you enter the host of the remote machine that will run Claude Code.